**Troubleshooting: an Anthropic Java SDK class cannot be found in the package you imported**

*Symptom.* A class from the Anthropic Java SDK for the Claude API exists, but an import of `com.anthropic.models.messages.*` does not bring it in.

*Cause.* Several groups of types live outside that package, some of them one level away. Find the class below and import it from its real home.

**Batch API types.** `BatchCreateParams`, `MessageBatch`, `BatchResultsParams` and `MessageBatchIndividualResponse` are in the `batches` subpackage, whose full name is `com.anthropic.models.messages.batches`.

**`AnthropicBeta`.** This class holds the beta-flag constants. Its package is `com.anthropic.models.beta`, which is the parent of `com.anthropic.models.beta.messages` and is separate from it.

**JSON helpers.** `JsonValue`, `JsonField` and `JsonSchemaLocalValidation` are not under `models` at all. Look in `com.anthropic.core`.

**`StreamResponse`.** It sits one level below the core package, and its full name is `com.anthropic.core.http.StreamResponse`.

**Exceptions.** `RateLimitException`, `NotFoundException`, `AnthropicServiceException` and the other typed exceptions come from `com.anthropic.errors`.

These imports cover the cases above:

```java
import com.anthropic.models.messages.batches.BatchCreateParams;
import com.anthropic.models.messages.batches.MessageBatch;
import com.anthropic.models.beta.AnthropicBeta;
import com.anthropic.core.JsonValue;
import com.anthropic.core.JsonField;
import com.anthropic.core.JsonSchemaLocalValidation;
import com.anthropic.core.http.StreamResponse;
import com.anthropic.errors.RateLimitException;
```

*A quick way to remember the layout.* Batch types are nested under `messages`, beta flags sit directly in `beta`, JSON types are in `core`, the stream type is in `core.http`, and failures are in `errors`.